**Keeping a new deck consistent with the last one**

Metrics that can be compared from one quarter to the next, in a layout the board already recognizes, come from one small setup step in Claude Cowork. Placing the previous quarter's board deck among the local files lets Claude adopt its structure and keep the measures aligned. The workflow runs without this file, as it is optional rather than required context.